**Claude Tag strips Claude's own `Authorization` header**

*My Bundle credential injects a custom header, not `Authorization`. So I expected any `Authorization` header that Claude puts on the request to pass through untouched. It vanishes. Why?*

Claude Tag removes it by design. Whenever a request from Claude matches a Bundle credential of one of the four types that the Claude Tag API (beta, Claude Enterprise only) manages, any `Authorization` header Claude supplied is dropped. Those types are `bearer`, `basic`, `gcp_service_account_key` and `oauth2_jwt_bearer`.

Which header the credential itself uses makes no difference. If your service needs both, a `bearer` credential takes a list of headers, so you can define `Authorization` there alongside the custom one.